Code borrowed from a colleague's project sends two long fields to `auth.claude.com` when it trades a login code for a token. The developer of a laundromat loyalty app isn't sure her own app should send them.

In Sign in with Claude (beta, so parameters can change), that depends on how her app is set up as a client:

- **Client assertion:** the app proves itself with a short-lived JWT from its identity provider. It sends `client_assertion` and `client_assertion_type`, whose value is `urn:ietf:params:oauth:client-assertion-type:jwt-bearer`.
- **Client secret:** the app sends `client_secret` in place of those two fields.
- **Public client:** the app has no client assertion. It omits `client_assertion_type` and `client_assertion`, and it also drops the function that reads the assertion file.

Her colleague's project uses the first setup. If the loyalty app is a public client, she deletes both fields and the file-reading function.